A doctoral student in pharmacology is writing a review and needs to back each statement with an original document. Sometimes he wants a whole paper, sometimes a single part of a long filing, and sometimes only a reference to cite.

The Maven Bio listing in the Claude marketplace calls this evidence-based analysis. Through the connector, Claude can search and read five kinds of document: FDA filings, SEC filings, clinical papers, press releases and conference abstracts. The listing names three forms in which they can be read: full text, structured sections or extracted citations. These forms line up with the student's three needs. Full text suits a paper he must read whole, structured sections suit a long filing, and extracted citations suit a statement that needs a reference.